# Questions and answers: checking each part of a Claude Code plugin

These questions concern a Claude Code plugin named `my-tool`, created with `claude plugin init my-tool` in the personal skills directory `~/.claude/skills/`.

**Which command runs the skill in the plugin's root `SKILL.md`?**
Type `/my-tool`, not `/my-tool:my-tool`. The file at `~/.claude/skills/my-tool/SKILL.md` counts as a personal skill in addition to being part of the plugin, which is why it has no prefix.

**When does the prefix apply?**
It applies to skills placed under `skills/` within the plugin. A skill called `example` there runs as `/my-tool:example`.

**Can Claude Code generate one of those skills for me?**
Yes. Give the scaffolding command the `--with skills` option and it creates a skill under `skills/`:

```bash
claude plugin init my-tool --with skills
```

**How do I tell whether the plugin's MCP server is working?**
Run `/mcp` inside the session to view the server's status. Connected is the status of a healthy server.

**How do I test a hook?**
Enable debug logging, cause the event that the hook matches, and then look at the debug log. A `PostToolUse` hook, for example, is triggered when you ask Claude to edit a file.

**The whole plugin is missing and nothing reports an error. What now?**
Suppose `claude plugin list` in the shell leaves the plugin out, and neither that output nor `/plugin` in the session shows an error. In that case, find out whether managed settings block skills-directory plugins, the name for plugins that load from a skills directory. An administrator can block them.